The end-user question is a prompt that the Claude Console might show at two moments in Enterprise Frontier Safeguards (EFS) setup on Claude Platform: when you create a workspace with EFS on, and when you turn on EFS for a workspace. It doesn't always appear. Note whether it did, because for an application with no approved user profile, the way to get a whole-application user profile depends on whether the Console asked.